**Q: I'm building a browser-testing subagent in Claude Code. It needs Playwright, which I haven't set up anywhere, plus the GitHub MCP server I already use. Do I have to pick one style of entry?**

You can combine both in the same `mcpServers` list:

```yaml
---
name: browser-tester
description: Tests features in a real browser using Playwright
mcpServers:
  - playwright:
      type: stdio
      command: npx
      args: ["-y", "@playwright/mcp@latest"]
  - github
---

Use the Playwright tools to navigate, screenshot, and interact with pages.
```

The `playwright` item is an inline definition, scoped to this subagent only. The `github` item is just a name, so it reuses the server you configured earlier. If this file sits in your project's `.claude/agents/`, the inline server loads only after you trust that folder.